**Q: Our policy has fuzzy lines like "no one who looks under 25". Can a deterministic rule setup with Claude handle those? Also, do small additions mean hand-writing JSON?**

The Claude Cookbook guide "Content policy enforcement with Claude" covers both cases. A clause like "no one who looks under 25" becomes an LLM assertion, which is a field whose value the model judges. In the compiled ruleset, the LLM-judged booleans that the compiler needed appear under `derived_fields`. The model supplies the judgment as a field value, and the rule engine, which calls no model, still decides the verdict. For small additions, the guide shows how to add a rule from a single plain-English sentence, so you can state it in prose.